Yusuf is writing a contributing guide for a community sports league's web app. He wants to tell volunteers at which moments to run an automated review and which form of it to use.

The `review-pr` command in the PR Review Toolkit plugin suggests three points in the workflow. Before committing, write the code, run the general code and error-handling reviews, fix any critical issues, then commit:

```
/pr-review-toolkit:review-pr code errors
```

Before creating a pull request, stage all changes and run every applicable review:

```
/pr-review-toolkit:review-pr all
```

Address all critical and important issues, run specific reviews again to verify, and create the PR.

After PR feedback, make the requested changes, run targeted reviews based on that feedback, verify that the issues are resolved, and push the updates.